**The cap on the size of an IP allowlist**

An organization's IP allowlist in the beta Claude API can hold only a limited number of IP ranges. If the list would grow beyond that maximum, the API responds with HTTP status 400 and reports the most ranges the list can hold in a numeric details field, `max_ranges`. The code that identifies this error is:

```
error_code: "ip_allowlist_too_many_ranges"
```